There are two ways to tell the Anthropic CLI (`ant`) which Claude Platform workspace a saved login profile should belong to. You can choose interactively, in which case the browser lists organizations and workspaces during sign-in; this is what plain `ant auth login --profile <name>` does. Or you can name the workspace on the command line and never see that picker, by adding the `--workspace-id` flag with an ID of the form `wrkspc_01...`:

```sh
ant auth login --profile <name> --workspace-id wrkspc_01...
```